**Someone from finance asked for a look at our Claude setup, and I'm about to hand over Claude Viewer. How much session detail comes with it on Claude Models on Google Cloud (Anthropic managed)?**

It comes with a great deal. `roles/claude.viewer` includes the Google Cloud IAM permission `sessions.get`, which lets the holder read every session's full event history, and not just a summary. The same permission covers the session itself, its event stream (`GET /v1/sessions/{session_id}/events/stream`), its resources and its threads, including each thread's events and stream. Viewer also holds `sessions.list`, so the person can find sessions through `GET /v1/sessions`.

The role cannot change anything, since it carries only `get` and `list` permissions. Grant it only if this person should be able to read session content.